**Zoom Windows Meeting SDK breakout room error 0: that means success, yes?**

No. Among the breakout room (BO) controller error codes, 0 is `BOControllerError_NULL_POINTER`, which means the BO controller is null because the SDK is not initialized. The three codes that follow it are also errors. Code 1, `BOControllerError_WRONG_CURRENT_STATUS`, reports an incorrect current status. Code 2, `BOControllerError_TOKEN_NOT_READY`, says the token is not ready. Code 3, `BOControllerError_NO_PRIVILEGE`, means there is no privilege to perform the action.